Owner's name, masked account number, and the city and state given by the system: these details accompany each account an advisor is shown after a name search of a custodian or a similar system with no household object. A mismatched owner's name is no reason to leave an account off, because the instruction to Claude is to present all the accounts that came back. This requirement comes from `partials/rules/account-only-systems.md` in Anthropic's Claude for Financial Advisors plugin.